**Two caching snippets in our repo disagree: one has `system` as a string, the other as an array. Is one of them a bug?**

Probably neither. They are the two prompt caching patterns of the Claude API TypeScript SDK, and each writes `system` in its own form.

The automatic pattern passes a plain string and puts `cache_control` at the top level of the `client.messages.create` request:

```typescript
cache_control: { type: "ephemeral" },
system: "You are an expert on this large document...",
```

The manual pattern passes an array of `{ type: "text", text, cache_control }` blocks, so the marker rides on the block:

```typescript
system: [
  {
    type: "text",
    text: "You are an expert on this large document...",
    cache_control: { type: "ephemeral" },
  },
],
```

Automatic is the recommended pattern, and manual is for fine-grained control.